**Q: I keep seeing "Claude for commerce" mentioned. What is it, and who is it meant for?**

Claude for commerce is Anthropic's offering for companies that want AI agents in their own app. According to its page on claude.com, Claude helps retail, travel, telecom, and entertainment companies build and deploy two kinds of agents: consumer agents, which talk with customers, and merchant agents, which are internal and run store operations. Anthropic describes these agents as living in the company's app and being connected to the company's own systems. The timeline Anthropic gives for building and deploying them is weeks.